**Q: We have the Linear bridge from claude-quickstarts running, and I want to rewrite the prompt and adjust the tools. If I edit the agent file and re-apply, that updates the existing agent instead of creating a second one, correct?**

Correct. To change the model, prompt or tools of the agent in the Linear × Claude Managed Agents quickstart, edit its file, `agents/linear-assistant.md`, and run `ant apply` bare, with no arguments:

```bash
ant apply
```

A bare `ant apply` reconciles every file that the lockfile, `claude-lock.json`, tracks, and it publishes a new version of the same agent. That differs from the first-time command, `ant apply agents environments`, which creates the agent and environment and records their IDs in the lockfile.